More than the answers themselves are collected when someone completes an Anthropic Interviewer session on or after March 23, 2026. Alongside the interview responses, Anthropic gathers account data associated with the participant, any metadata tied to the survey or study, and participation metadata, of which session identifiers and timestamps are examples. Anthropic groups all of this information from its research survey tool under one name, Study Participation Data.